The help desk bot at a bicycle shop gets two kinds of messages: quick ones about opening hours and tricky ones about which parts fit together. Its developer wrote a keyword filter to guess which messages deserve reasoning. Adaptive thinking on the Claude Messages API can replace that filter, because Claude itself determines whether and how much to think. The request selects it in the `thinking` field:

```json
{"thinking": {"type": "adaptive", "display": "summarized"}}
```

The `"adaptive"` type accepts two other fields: `display`, which sets the text that thinking blocks hold, and `block_binding`, which needs the `thinking-binding-controls-2026-08-01` beta.

If some route must never think, the opposite setting is `{"type": "disabled"}`. It means no thinking and takes no other fields. Claude Sonnet 4.6 accepts both types, while Claude Opus 5.5 returns a 400 error for `"disabled"`.